**Q: I haven't run an experiment in years. My job is tracking programs and reporting upward. Is there a reason for me, or our R&D executives, to use Claude with Benchling?**

Yes, the Benchling integration in Claude is aimed at both roles. Program leads can use it for automatically generated reports that combine Benchling study results with external context or public data, giving a clear picture of progress and next steps. R&D leaders and executives can use it for portfolio-level insights, meaning a view across multiple programs, to spot trends and benchmark against public industry data. Results follow the access permissions already set in Benchling.